Usage tiers on the Claude API are the levels, such as Start, Build and Scale, by which an organization's limits are defined. Placement on a tier is automatic and rests on two inputs: the organization's usage history and its account standing. The placement can change, since an organization can move to a higher tier over time as it uses the API.